**Q: My understanding is that the Zocks meeting tools for Claude only deal with meetings that have already happened. Correct?**

That's mistaken, because one of the tools is named for upcoming sessions. The Zocks listing in the Claude marketplace shows three tools with the `meetings` prefix:

```
meetings_list_past_sessions
meetings_list_upcoming_sessions
meetings_get_transcript
```

Judging from the names, `meetings_list_past_sessions` lists sessions that are over, `meetings_list_upcoming_sessions` lists the ones still ahead, and `meetings_get_transcript` gets a transcript. They belong to the eight tools listed for Zocks, which connects Claude to the client data that financial advisors rely on, including meeting insights.